A climbing-gym membership app receives a visitor from Claude who asked to skip the login form, and the server now has a problem: it has no idea who this climber is. The junior developer searches the incoming request from Claude for an identity.

Identity comes from a second request that the app makes itself. With signing in with Claude (a Beta Service), sign-up from a connector nests two requests. Claude's request asks the app's authorization server for access to the person's account. Inside it, the app sends its own sign-in request to `auth.claude.com`, and that request asks who the person is. The climber approves it on Claude's approval page. The direction differs too: the first goes from Claude to the gym app, and the second goes from the gym app to `auth.claude.com`. Details can change while the feature is in beta.